The Claude Messages API error `only when the call's tool is a custom tool that the request defines` (status 400) also appears when a custom tool's definition was removed too early. A call with a running result needs its tool defined for as long as that result is in `messages`, even after the call has ended. Put the definition back and keep it in every later request. Deleting just a late result won't fix it, since the running result needs the definition too.